Rigid workflows break when something goes wrong or when a step doesn't apply. Nick Benyo, a Software Engineer at Jamf, said this of the full React web apps he had seen teams use to provision resources and spin up pipelines, apps that usually need a whole team to build and maintain. He argued that such structured workflows make a stronger case than the engineer self-evaluation skill Jamf had already built. Asked by Anthropic about untapped potential, he named them the big opportunity for Claude Cowork, which he described as adaptive by default.